**Why does the agent keep fumbling a dropdown menu?**

Repeated failed attempts to pick an option from a dropdown, or to drag a scrollbar, point to a difficulty that can occur with mouse movement: some controls might be hard for Claude to handle that way. The remedy to try is a change in the prompt, telling the model to rely on keyboard shortcuts for those elements. This applies when a model such as Claude Sonnet 5.5 drives a desktop through the Claude API computer use tool, the feature that provides screenshots plus mouse and keyboard control.